# Memo: Why the Research Assistant Should Leave Claude Sonnet 5

**Situation.** Our assistant runs on the Claude API with Claude Sonnet 5. Users switch between a browsing mode and an analysis mode, and each switch rewrites `tools`. That list forms the very front of the prompt prefix, so each rewrite invalidates the entire prompt cache. For this reason `tools` is normally left fixed for a conversation's lifetime.

**Available fix.** Mid-conversation tool changes, a beta feature, add or remove tools between turns while the cached prefix survives. The application appends a `"role": "system"` message to `messages[]`, with a `tool_addition` or `tool_removal` block in its `content`:

```json
{"role": "system", "content": [
  {"type": "tool_addition",
   "tool": {"type": "tool_reference", "name": "search_database"}}
]}
```

A referenced tool must already be declared in `tools[]`. A message holding a `tool_removal` must come immediately before an assistant message or be last in `messages`.

**Obstacle.** Claude Sonnet 5 does not support the feature. Claude Sonnet 5.5, Claude Sonnet 5.6 and Claude Haiku 5.5 do, along with Claude Opus 4.8, 5, 5.5 and 5.6, Claude Fable 5, 5.1 and 5.2, and Claude Mythos 5, 5.1 and 5.2.

**Proposal.** Move to Claude Sonnet 5.6 and send the beta header `inline-tools-2026-09-15`. On the Claude API, Claude Platform on AWS, Claude Models on Google Cloud (Anthropic managed) and Microsoft Foundry, it accepts changes by reference or by value, meaning a `tool_addition` may carry a full definition.

**Caution.** The rewriting code must be removed. Editing a tool's entry in `tools[]` also invalidates earlier thinking blocks, and sending those back returns a 400 on Claude Sonnet 5.6.